The Faraday connector, which lets Claude configure and operate an account on the Faraday customer context platform, has a stated boundary on its reach. According to its listing in the Claude marketplace, every tool operates only within the Faraday account that the user authenticates as. The listing also says that the tools work over Faraday's own first-party API.